**Questions from a longtime Claude Cowork user**

The answers below describe the new Claude experience that merges Claude Cowork and chat. Pro, Max, and Ultra accounts receive it in stages, and Team and Enterprise accounts have it where Chat and Cowork unified is turned on.

*I wrote Global instructions for Cowork. Where are they now?*
That setting has become part of Instructions for Claude. The path is Settings > Your Claude, and in the older Settings layout it is Settings > Account. Instructions for Claude holds preferences that apply to every conversation, so check that the text there matches what you want.

*Some of my Cowork tasks ran only on my laptop. What happened to their memory?*
Memory from Cowork tasks that ran only on your computer remains attached to those tasks. This is distinct from what Claude remembers from your chats, which it uses in the tasks it works on for you.

*A conversation took a wrong turn. Can I branch from a message further up?*
Not at present. One of the current limitations of the new experience is that you can't branch a conversation from an earlier point. You can stop or redirect Claude while it works.

*A coworker on the same plan seems to have usage counted differently. Is that possible?*
It is. For as long as the new experience is rolling out, usage may be measured slightly differently for accounts that have it than for those that don't, and accounts on the same plan move over at different times.

*How do I see my own usage?*
Settings > Usage shows your current usage.